**Questions and Answers: What Steno's Founders Said About Transcript Genius**

*Who founded Steno?*
The legal support services company was founded by Dan Anderson (Co-Founder and Chief Technology Officer), Greg Hong (Co-Founder) and Dylan Ruga (President and Chief Legal Officer). Having offered law firms centralized transcript storage, they saw room to go much further with generative AI. The result was Transcript Genius, a transcript analysis platform driven by Claude 3 Opus.

*Why did they build it?*
Hong said that attorneys, asked what other technology would improve litigation, frequently named the time-consuming and tedious work of reading and analyzing transcripts. "When we saw what Claude could do, building Transcript Genius was a no-brainer," he said.

*How much effort did the build take?*
Anderson said that a proof of concept was up within a week and that one and a half engineers built everything needed.

*Has a founder used it on a real case?*
Ruga said that while litigating a legal malpractice case, he asked Claude 3 Opus to find all evidence of malpractice in one transcript. In his telling, it grasped the four things that must be proved and located specific evidence relevant to them, although the transcript never discussed those elements.

*How does trust come into it?*
Anthropic's case study notes that attorneys rely on a system only once they trust it. Anderson mentioned "horror stories of other models citing cases that don't actually exist" and said that working with "a high-integrity model like Claude" helps preserve customers' trust.

*How have attorneys reacted?*
Most of them don't follow the latest AI advancements, Anderson said, so many were meeting a model of Claude's caliber for the first time. "And it's kind of mind-blowing for them," he added.